**Which transcripts may the analyzer open?**

Someone improving a Claude app through repeated eval rounds has to read failures to decide what to change, and whatever gets read tends to get fixed case by case. The default solution gives the analyzer, which does this reading, one group of cases to study every round. That group is called train. All remaining cases are called test: they run and receive scores each round but are never opened. The winning round and the reported result both come from test.